**"Download your data" and "Delete your data" in Claude**

"Download your data" and "Delete your data" are the two choices on the step that follows "Start fresh," the option that closes a personal Claude account without moving work into a Team or Enterprise organization. "Download your data" gives you a copy of your chats, projects, and memory, without the original files you uploaded. "Delete your data" is for people who don't want a copy. Either way, the personal account closes and its data will be deleted per Anthropic's data retention practices. Some accounts don't show the download choice.